**Manifest fields outside the schema**

A field that the plugin manifest schema doesn't define, such as a misspelled one, is ignored when Claude Code loads the plugin. To catch such fields, run `claude plugin validate`, which warns with `Unknown field '<key>'`. Adding `--strict` turns that warning into a validation failure; otherwise it doesn't fail the run. Either adopt the field name suggested in the warning or take the field out.